The settings page of a genealogy app is getting an on/off switch for the spending limit on its nightly archive-search agent. Assuming a limit can only be chosen once, the developer has sketched code that tears down the recurring job and rebuilds it at every toggle.

None of that is necessary for a scheduled deployment in Claude Managed Agents (beta, `managed-agents-2026-04-01`), the object that creates sessions on a cron schedule. Its `budget` follows different update rules from a session's: it is not create-only and has no one-way door. It is accepted on create and on update. Switching off is an update that clears it:

```json
{"budget": null}
```

Switching on later is an update that adds it back, here at $5, with `amount` as a string in cents:

```json
{"budget": {"type": "limit", "max_list_cost": {"amount": "500", "currency": "USD"}}}
```

Each toggle takes effect from the next fired session; running sessions keep their original cap.